**I read that Claude's support guidance is only about sorting tickets. What if I want Claude to talk with customers?**

*Our plan is a chat window on the help page that follows what the conversation is about.*

Ticket sorting is only one of two support-related guides on Claude Platform. The other is the customer support agent guide, which shows how to build intelligent, context-aware chatbots with Claude to enhance customer support interactions. A chat window on your help page is the case it addresses.

The split between the two production guides is by job. Ticket routing gives best practices for classifying and routing support tickets at scale, while the customer support agent guide is about the chatbot that converses with your customers. For your plan, read the second one.